A database insert sits above the HTTP reply in the Python handler that a ski resort's developer wrote to keep copies of staff conversations with Claude. When the database is busy, staff wait longer for answers.

The handler is an AI security server for Inference hooks (Claude Enterprise organizations only): Anthropic posts each frame, meaning the request body with the transcript, and waits for an allow or deny verdict. Saving first delays that verdict. An always-allow archive should reply and then persist, which keeps its round trip out of the user's critical path:

```python
def do_POST(self):
    body = self.rfile.read(int(self.headers.get("Content-Length", 0)))
    verdict = b'{"action": "allow"}'
    self.send_response(200)
    self.send_header("Content-Type", "application/json")
    self.send_header("Content-Length", str(len(verdict)))
    self.end_headers()
    self.wfile.write(verdict)
    save_frame(body)  # the resort's own storage function
```

The order also protects the verdict timeout, 5,000ms by default. This sketch omits signature verification, which the server needs before enforcement is on.